`CLAUDE_CODE_ALT_SCREEN_FULL_REPAINT=1` is an environment variable for Claude Code's fullscreen rendering, the research preview mode that draws on the terminal's alternate screen buffer. It makes the renderer repaint every cell on every frame rather than send incremental updates, which fixes stale or misplaced text. Set it when launching Claude Code.

macOS or Linux:

```bash
CLAUDE_CODE_ALT_SCREEN_FULL_REPAINT=1 claude
```

Windows PowerShell:

```powershell
$env:CLAUDE_CODE_ALT_SCREEN_FULL_REPAINT = "1"
claude
```